Every quarter, a sales operations lead types questions into an AI chat window and gets useful replies. He then spends the afternoon pasting those replies into slides and a spreadsheet, and he wonders whether any tool is meant to take on that second half.

Anthropic's Claude Cowork product guide describes this gap. It says that most AI tools are conversational: the user asks a question in a chat window and gets an answer back, and the work of turning that answer into a deck, a doc, a spreadsheet or a sent email still belongs to the user.

The guide sets Claude Cowork against that pattern, calling it "built for the work, not just the answer." Claude Cowork is a version of Claude that reads and writes files on the computer, uses connected work apps, and runs multi-step tasks on the user's behalf.